**We ship the same app on several clouds, and I'd like one Claude model whose preserved thinking support I can count on wherever we deploy. What are my choices?**

Pick Claude Opus 5.5, Claude Sonnet 5.5, or Claude Haiku 5.5. Preserved thinking determines which earlier thinking blocks Claude can use when you send them back, and only these three models have it on every listed platform: the Claude API, Amazon Bedrock, Amazon Bedrock (bedrock-runtime), Claude Platform on AWS, both Google Cloud offerings (Anthropic managed and Google managed), and Microsoft Foundry hosted on Anthropic or on Azure.

Two four-model lists set that limit. Amazon Bedrock adds only Claude Fable 5.1 to the trio, and Microsoft Foundry (hosted on Azure) adds only Claude Sonnet 5.6.